# How to adapt the Python sample for receiving files from Claude

These steps prepare a Python MCP server, already working as a Claude connector, to take uploads through the experimental extension `io.modelcontextprotocol/files`.

1. **Match the tested version.** Anthropic's Python sample was run with `mcp` 2.3.0 and uses its low-level `Server`. The TypeScript sample, for comparison, was run with `@modelcontextprotocol/server` 2.4.0 and `createMcpHandler`.

2. **Write the three tool functions above the sample.** They are `list_tools`, `create_target`, and `second_call`, which TypeScript spells `listTools`, `createTarget`, and `secondCall`. Make `create_target` return two values, a signed URL for the upload and the `requestState` string that lets you match the second call to the first:

   ```python
   url, request_state = await create_target(params, ctx)
   ```

3. **Return dictionaries with `resultType`.** Every result carries that key. For `tools/list`, add `ttlMs` and `cacheScope` as well.

4. **Never omit `content` from a `complete` result.** With no valid `content` list, the SDK can drop `isError`, and your refusal appears to be a success. A safe refusal has all three keys:

   ```python
   {
       "resultType": "complete",
       "isError": True,
       "content": [{"type": "text", "text": "This tool doesn't take a file's data in the call."}],
   }
   ```

5. **Supply `TOKEN_VERIFIER`.** This object needs an async method called `verify_token`. Have it return an `AccessToken` when the token is valid. Have it return `None` when the token is invalid, has expired, or was issued for another server. Keep it in the server together with `AUTH`, the SDK's `AuthSettings`, or calls with no token will reach your tool.

6. **Read the token where you need it.** Import `get_access_token` from `mcp.server.auth.middleware.auth_context` and call `get_access_token()` to obtain the `AccessToken` that the verifier returned.